`Senior-PM-Job-Post.docx`, the job post in the worked example of the job-post-builder skill from Anthropic's Small Business plugin, follows the reference file `job-post-structure.md`. It has seven sections: an opening hook on why the role exists now; About the company, in 3–4 sentences; About the role, describing what success looks like 12 months in; What you'll do, in 5–6 bullets led by action verbs; What we're looking for, separating required from preferred qualifications; Compensation; and How to apply, in one sentence. The length target is 500–650 words.